A Claude Code session can still have some GitHub access after an administrator blocks GitHub hosts, because part of that access goes through Anthropic. Calls to built-in tools named with the `mcp__github__` prefix are one case that can stay open when the runner registers directly with Anthropic or uses Anthropic-managed git, the git access set up by claude.ai. This limit applies to both ways of blocking those hosts at the self-hosted Agent Proxy (public beta): a request hook and Claude Tag bundle rules.